When a response from Claude has the stop reason `tool_use`, the calling code must run the requested tool, send back the result and ask again. The Claude Cookbook tool evaluation notebook of September 10, 2025 (`anthropic` Python SDK, `claude-sonnet-4-6`) repeats that cycle until a different stop reason arrives:

```python
while response.stop_reason == "tool_use":
    # run the tool and append its result to messages
    response = client.messages.create(
        model=model,
        max_tokens=4096,
        system=EVALUATION_PROMPT,
        messages=messages,
        tools=tools,
    )
    messages.append({"role": "assistant", "content": response.content})
```

`EVALUATION_PROMPT` is the evaluator system prompt. An identical call precedes the loop, and the whole routine is the function `agent_loop(prompt, tools)`.